**I saw a Python snippet with an empty `AnthropicAWS()` constructor. How does it know my region? Can you show a full working call?**

With no arguments, `AnthropicAWS()` takes the AWS region from `AWS_REGION` and the workspace ID from `ANTHROPIC_AWS_WORKSPACE_ID`. Both are required for Claude Platform on AWS, and neither falls back to a default, so set them first. A minimal call looks like this:

```python
from anthropic import AnthropicAWS

client = AnthropicAWS()
client.messages.create(
    model="claude-opus-5-6",
    max_tokens=1024,
    messages=[{"role": "user", "content": "Hello"}],
)
```

The class comes from `pip install -U "anthropic[aws]"`. The model ID is the bare string `claude-opus-5-6`, with no `anthropic.` prefix. AWS credentials for signing are resolved through the standard chain: constructor arguments, environment, shared profile, then assumed role or instance metadata.